**Q: We run a platform that offers Claude to our own customers, and we're on Legacy ZDR. What do we have to do before using Claude Opus 5.6 without retention?**

There are two requirements. First, get your Anthropic account team to confirm that you're eligible to use Claude Opus 5.6 under legacy zero data retention (Legacy ZDR), since having the arrangement doesn't make every organization eligible. Second, accept the Platform Zero Data Retention terms. You can skip that acceptance if terms you signed earlier already cover Claude Opus 5.6.

One exception concerns the kind of product you offer. If your account team confirms that all you have are non-promptable offerings, the Platform Zero Data Retention terms aren't required for those offerings. The exception depends on that confirmation from the account team.